**I heard most of the Anthropic SDK for Java is machine-generated. If I patch a file by hand, won't my change just get wiped out the next time the generator runs?**

The first half is right and the second is not. Most of the code in anthropics/anthropic-sdk-java is produced by a generator, but CONTRIBUTING.md says that modifications to the code are persisted between generations. Your hand-written patch survives a regeneration. The cost is a different one: manual patches and changes coming from the generator may collide and produce merge conflicts. Expect your edit to be kept, and be aware that it may conflict with what the generator changes later.